A consultant advising a mid-sized retailer wants a short, ordered list of long-term security work, with something the client can begin this week for each item.

Michael Moore's article "Seven security projects for defenders to start now," published by Anthropic in December 2026, opens with these four projects:

1. Build observability that agents can use.
2. Build an evergreen estate map.
3. Design infrastructure for resilience and flexibility.
4. Shorten vulnerability and patch timelines.

Every project in the article comes with a first step teams can take now. For these four, the steps are to time the answers to 10 first-hour incident questions, look up 10 assets from last week's alerts in the inventory, time a from-scratch rebuild of one critical service without the production identity provider or any credential an intruder could hold, and trace where the time went on the last 20 critical vulnerabilities.